A questionnaire lands on the desk of a product manager whose company sells a Claude-based CAD-support assistant to machine shops. A prospect has asked whether the vendor can provide Anthropic's enterprise safeguards offering as part of its product. The manager has been leaving that line blank.

The relevant announcement came on December 17, 2026: companies could offer Enterprise Frontier Safeguards (EFS) to their own customers. Offering EFS was in beta, and it carried a condition on each side. The company making the offer had to be approved, and the customer receiving it had to be eligible.

An accurate answer therefore depends on checks. The manager finds out whether the company is approved, whether this machine shop is eligible, and whether the product's platform is among those where offering EFS is available. The reply also states the beta status.